**Q: I added my LAN address to `ALLOWED_ORIGINS` for the MCP Inspector, and now localhost is rejected. I thought the variable just added to the defaults?**

It doesn't add to them. Once `ALLOWED_ORIGINS` has a value, the MCP Inspector uses that list in place of its default allow-list of browser origins, with no merging. Since your value named only the LAN address, the loopback origins dropped out.

Write out every origin you'll browse from, including each loopback form you want to keep:

```
ALLOWED_ORIGINS=http://localhost:6274,http://127.0.0.1:6274,http://192.168.1.50:6274
```

This example lists `localhost` and `127.0.0.1` separately, and every entry carries its `http://` scheme, which is required.